Anything a sandboxed Bash command reads in Claude Code can be sent to a website or server that you allow, so broad hosts like `github.com` are best left unapproved. The decision can come up mid-session. While you work in the Manual permission mode, a command reaching for a host not yet allowed may trigger a prompt where **Yes** permits that host for the session. Its title is **Network request outside of sandbox**.